A consultant is rewriting a mainframe program on a laptop that cannot run the original. All she has are outputs recorded from earlier runs, and her client asks what level of proof to expect.

The Code Modernization plugin for Claude Code gives each module one verdict, computed by `scripts/proof_pack.py` from the evidence files, with the rules written into the output:

- **PROVEN**
- **PARTLY PROVEN**, with what is missing
- **NOT PROVEN**, when nothing ran, something differs, or a test fails

Her case has a ceiling. If the old system cannot run where the work is done, as with a mainframe program or a system that only runs in production, the old behavior can be checked only against recorded outputs. The best possible verdict is then PARTLY PROVEN, and the report page says so plainly.